MCP (Model Context Protocol) capability discovery in Claude Code covers the `tools/list`, `prompts/list` and `resources/list` calls. Version 2.1.191 (June 24, 2026) made these calls retry transient network errors with short backoff. MCP OAuth was improved in the same version: its discovery and token requests began retrying once after a transient network error, and headless environments began skipping the browser popup and going straight to the paste-the-URL prompt.